The Review endpoints of the beta Compliance API on the Claude platform all sit under the path prefix `/v1/compliance/review`. Three resources hang off that prefix. Review cases are at `/cases`, review notices from Anthropic are at `/notices`, and review items, which are messages Anthropic flagged for an organization to review, are at `/items`. Cases and notices can each be listed or read one at a time, and cases also accept a response.

```
/v1/compliance/review/cases
/v1/compliance/review/notices
/v1/compliance/review/items/{item_id}
```